Face ID or a passcode on iPhone, and a fingerprint or passcode on Android, are the ways a user reveals hidden balances again in Claude's Personal Finance beta on a phone. These unlocks apply while one specific setting is turned on and concealing the balances. That setting is privacy mode, announced in the Claude changelog on December 18, 2026.